**Programmatic tool calling (PTC) on the Messages API**

Programmatic tool calling changes where Claude's web tools run. Claude writes Python in a `code_execution` sandbox, and that code invokes `web_search` and `web_fetch`. Only the summary that the code prints comes back into the conversation. The alternative is direct calling, in which Claude calls each tool itself and every result makes a round trip through the API. The Claude Cookbook's June 25, 2026 agentic search harness uses PTC with `claude-sonnet-5-5` as its tested model.